Half credit is what an inventory agent earns when it passes an eval task but does so slowly. A result of that kind is marked PASS-SLOW, and it is weighted at ½, while an ordinary PASS is weighted at 1. Adding the two and dividing by the 12 tasks gives (PASS + ½·PASS-SLOW) / 12, which is the scoring formula of the StockPilot workshop in the anthropics/cwc-workshops repository.